A university fundraising office wants to run its alumni calling drives through Zoom Contact Center from its own app. Luis, the developer, assumes one editing permission will let him create a drive, change its details and remove it afterward.

Outbound campaigns are split more finely than that. The Zoom plugin's classic OAuth scopes reference in anthropics/knowledge-work-plugins lists four separate scopes, or named permissions, each with its own APIs:

- `contact_center_outbound_campaign:read:admin`: List outbound campaigns, Get an outbound campaign
- `contact_center_outbound_campaign:write:admin`: Create an outbound campaign, Update an outbound campaign status
- `contact_center_outbound_campaign:update:admin`: Update an outbound campaign
- `contact_center_outbound_campaign:delete:admin`: Delete an outbound campaign

The detail Luis has to watch is that changing a campaign's status falls under `:write:admin`, while updating the campaign itself falls under `:update:admin`. An app that handles the whole lifecycle requests all four.